An analyst at a freight company sends Claude both quick lookups and hard routing puzzles. He has to choose between fixing the amount of reasoning himself and handing that choice over.

The `thinking` parameter of the Claude beta Messages API supports both approaches, though the `type` values accepted depend on the model. With the adaptive type, Claude decides when to think and how much:

```json
"thinking": {"type": "adaptive"}
```

With the enabled type, called manual extended thinking, the developer sets `budget_tokens`, which must be at least 1,024:

```json
"thinking": {"type": "enabled", "budget_tokens": 1024}
```

Thinking tokens count toward the `max_tokens` limit. When the analyst picks a `max_tokens` value, he has to allow for the reasoning as well as the visible answer, because both draw on the same limit.